`replacesBuiltinTools.WebFetch` on a `managedMcpServers` entry in Claude Desktop on 3P names a tool of that MCP server that returns a page as text. Claude's web fetch then gets every page through it, passing the URL in an argument named `url`. Unset keeps Claude Desktop's own fetch. Set it on one server only, or web fetch turns off. Web fetch also stops for anyone given the server who has it turned off. The server decides what it reaches: `allowedEgressHosts` and the sandbox do not limit it.

```json
"replacesBuiltinTools": { "WebFetch": "fetch_page" }
```